Motley is a plugin listed in the Claude marketplace and made by Motley Stories AG. Its listing carries the "Anthropic verified" label. According to that listing, the plugin lets people query their business data through a semantic layer, meaning a set of shared metric definitions. The listing also says Motley can power reports, dashboards, and automations with live data.